**Q: Reviewing a colleague's streamable-HTTP MCP server. It never looks at the `Origin` header. How serious is that?**

It breaks a requirement of the MCP (Model Context Protocol) spec. The deployment checklist in the `build-mcp-server` skill, from Anthropic's `mcp-server-dev` plugin, says the `Origin` header has to be validated on `/mcp`, the endpoint that handles MCP requests in the skill's scaffold. The checklist marks this as a spec MUST and gives its purpose as DNS rebinding prevention. Unlike the checklist's CORS item, which applies only if browser clients will connect, the `Origin` item carries no condition. Your colleague's remote server needs the validation added to pass the checklist.